**I'm nervous about Claude Code churning away on our GitLab runners for hours. Is there a `--timeout` flag or something similar to cap it?**

You have two controls, and the time limit comes from GitLab itself. The Claude Code flag `--max-turns` caps the number of back-and-forth iterations. GitLab's job-level `timeout` keyword caps the total execution time of the job. Here they are together, with 10 as an example turn count:

```yaml
claude:
  stage: ai
  timeout: 30m
  script:
    - claude -p "Review this MR" --max-turns 10
```

Setting suitable values for both also helps with cost in the beta Claude Code GitLab CI/CD integration, since runs consume runner compute minutes as well as tokens.